On Friday afternoon, a curriculum planner for schools parks half-written unit plans in a database row containing one opaque string. On Monday, it can't continue any of them.

Two rules of Resumable Messages (beta header `resumption-2026-10-08`) explain the failure. The resumption token, which lets a paused turn carry on in a later request, expires after 24 hours, so a weekend is too long. The token is also not enough by itself. To resume later, the planner has to keep:

* the request
* the complete blocks returned so far
* the latest `container` ID, if there is one
* the last token

The resuming request sends the blocks as one `assistant` message at the end of `messages` and sets `resumption.token`. Keeping any incomplete text also helps if the turn has to continue without a token.